**Is there a Claude plugin for NetSuite development? I write SuiteScript most days and heard something was on the marketplace.**

Yes. The Claude marketplace lists a plugin called NetSuite SuiteCloud, at claude.com/marketplace/plugins/netsuite-suitecloud. Its stated purpose is to "Develop NetSuite SuiteCloud solutions with SuiteScript, SDF, and best practices," so SuiteScript work falls squarely within what it is for. The listing describes the plugin as compatible with Claude. NetSuite SuiteCloud supplies Claude with a set of skills for SuiteCloud development, and SuiteScript and SDF are the two areas named in both its one-line summary and its list of skills.